`YUVRawDataI420` represents one raw video frame in the Zoom Video SDK for Linux. As the Zoom plugin's Linux guide in anthropics/knowledge-work-plugins shows, it reports its size, its Y, U and V planes, an optional alpha plane, a timestamp, a rotation of 0, 90, 180 or 270, and a boolean from `IsLimitedI420()`. Here `data` is the frame pointer:

```cpp
int width = data->GetStreamWidth();
int height = data->GetStreamHeight();
char* yBuffer = data->GetYBuffer();
char* uBuffer = data->GetUBuffer();
char* vBuffer = data->GetVBuffer();
char* alphaBuffer = data->GetAlphaBuffer(); // Optional
unsigned long long timestamp = data->GetTimeStamp();
int rotation = data->GetRotation(); // 0, 90, 180, 270
bool isLimited = data->IsLimitedI420();
```